A developer at a public library's catalog service keeps cataloging procedures in a GitHub repository and has been pasting them into each prompt by hand. Claude Managed Agents, in beta, can load them as skills (folders of instructions built around a `SKILL.md` file) when a session mounts the repository. The request is the ordinary repository mount. In Python, with `client`, `agent` and a cloud `environment` already created:

```python
session = client.beta.sessions.create(
    agent=agent.id,
    environment_id=environment.id,
    resources=[
        {
            "type": "github_repository",
            "url": "https://github.com/org/repo",
            "mount_path": "/workspace/repo",
            "authorization_token": "ghp_your_github_token",
        },
    ],
)
```

Nothing in the call mentions skills. The platform scans the root `.claude/skills` directory when the session starts, provided the agent's `read` tool is on. `mount_path` is optional, and leaving it out places the repository at `/workspace/<repo-name>`. Skills load with no review step, so she should mount only a repository she trusts.